If Claude can't use a Claude Tag Bundle credential because approval hasn't come yet, an API update to that credential will be refused. The same holds when the credential isn't enabled in claude.ai. The Claude Tag API, a beta limited to Claude Enterprise organizations, lets you read a credential in either condition but rejects updates and deletes with status `400` and the code `credential_read_only`. People change or delete it in claude.ai. In the API response, the condition appears as `read_only` with the value `true`.